**Q: I heard the AI code reviewer Greptile goes through more than a billion lines of code a month. Is that figure real, and how much does it find?**

That figure matches Anthropic's customer case study on Greptile, which describes the company as reviewing over a billion lines of code each month. The case study also gives a headline number for findings: 1 million issues caught per month. Both are monthly figures as of the case study's publication, reported for Greptile's AI agents, which review pull requests with full codebase context and are built on the Claude Agent SDK.